**Q: When the model searches for a tool in my MCP host, should the search results include the full schemas?**

In the three-layer pattern for Model Context Protocol (MCP) progressive discovery, they don't. The first layer, called the catalog, is a small set of meta-tools that the host exposes for searching available capabilities. Its `search_tools` tool accepts a natural-language query and returns concise matches, with names and one-line descriptions only. In TypeScript-style notation:

```typescript
search_tools({ query: "update salesforce record" })

→ [
    { name: "salesforce_updateRecord", description: "Update fields on a Salesforce object" },
    { name: "salesforce_upsertRecord", description: "Insert or update based on external ID" }
  ]
```

Full schemas arrive in the second layer, inspect, once the model has identified a candidate. The third layer, execute, is the actual tool call.